**How Claude reads and edits documents in the course chatbot**

Claude can both look at a document and change it in the CLI chatbot from Claude Academy's "Claude with Amazon Bedrock" course. Each ability corresponds to a tool: reading relies on a tool that reads a document's contents, and editing relies on a tool that updates them. These are the two core tools, and the component implementing them is the project's Model Context Protocol (MCP) server.